**Building a wrapper that sends every Claude call through `WithRawResponse` in C#, both streaming and not. How does each path get back to typed data?**

Each path has its own method in the Anthropic C# SDK. `WithRawResponse` gives you the HTTP-level response, and you parse it afterward according to the kind of call.

A non-streaming call such as `Messages.Create` uses `Deserialize()`, which gives a `Message`:

```csharp
var response = await client.WithRawResponse.Messages.Create(parameters);
Message deserialized = await response.Deserialize();
```

A streaming call such as `Messages.CreateStreaming` uses `Enumerate()`, which gives an `IAsyncEnumerable` to loop over:

```csharp
var response = await client.WithRawResponse.Messages.CreateStreaming(parameters);
await foreach (var item in response.Enumerate())
{
    Console.WriteLine(item);
}
```

Your wrapper therefore needs two branches, one per call type. The `Message` type lives in the `Anthropic.Models.Messages` namespace.